An esports league's engineer plans to bounce the Kubernetes pods behind Claude's match-results tools and hope they come up with good certificates. A safer sequence exists.

For a Claude Enterprise MCP tunnel on Helm whose setup added a new certificate authority (CA) after the stored one was lost, these commands read `ca.crt` and `tls.crt` from the `mcp-tunnel` Secret, verify them with OpenSSL 3, and restart the deployment:

```bash
kubectl -n mcp-tunnel get secret mcp-tunnel -o jsonpath='{.data.ca\.crt}' | base64 -d > ca.crt
kubectl -n mcp-tunnel get secret mcp-tunnel -o jsonpath='{.data.tls\.crt}' | base64 -d |
  openssl verify -no-CApath -no-CAstore -CAfile ca.crt &&
  kubectl -n mcp-tunnel rollout restart deployment/mcp-tunnel &&
  kubectl -n mcp-tunnel rollout status deployment/mcp-tunnel
```

The first line overwrites any `ca.crt` in the current directory. Continue only if the check prints `OK`; otherwise revoke nothing. An install with another name uses that name in place of `mcp-tunnel`. Research preview tunnels need release 3.0.0 or later.